**Question:** My MCP server uses OAuth, but Claude Code can't discover its auth metadata the standard way. Can I point it to the right URL myself?

**Answer:** You can. Claude Code 2.1.69, released March 5, 2026, added a config option for MCP (Model Context Protocol) servers called `oauth.authServerMetadataUrl`. Its value is a custom OAuth metadata discovery URL, and it's intended for your situation, where standard discovery fails. Set it in the configuration of the server that has the problem. Because the option first shipped in 2.1.69, check `claude --version` if your install might be older than that.